# Briefing: changes the user did not start in a Zoom Video SDK for Web app

Several events in the Zoom Video SDK for Web can report things that happen to the current user. The event-handling guide in the Zoom plugin, a partner-built Claude plugin, shows how each one appears and how its example code responds.

**Losing the session.** In the guide's `connection-change` example, the 'Reconnecting' state brings up a reconnecting UI and the 'Fail' state logs an error. The 'Closed' state triggers cleanup and a disconnect message that includes the reason. Possible reasons include 'ended by host', 'kicked by host' and 'session ended'.

**Being muted.** The `current-audio-change` event describes the current user's audio through `action`, `type` and `source`. When `action` is 'muted', `source` is a value such as 'active' or 'passive(mute all)', and the example logs it and calls `updateMuteUI(true)`. The same event also reports 'unmuted', 'leave' and 'join'. A join comes with a `type` of 'computer' or 'phone'.

**Being asked to unmute.** A request from the host arrives as `host-ask-unmute-audio`, with a `reason` in the payload. The example answers it by calling `showUnmutePrompt()`.

**Being forced to stop sharing.** When the current user's screen share is stopped for them, `passively-stop-share` fires. The guide gives 'PrivilegeChange' and 'AnotherShareStarted' as sample reasons:

```javascript
client.on('passively-stop-share', (payload) => {
  console.log('Forced to stop sharing:', payload);
  // Reasons: 'PrivilegeChange', 'AnotherShareStarted', etc.
});
```

A change in the share privilege has its own event, `share-privilege-change`, which puts the privilege in `payload.privilege`.